Every month, an operations analyst at a game studio runs two requests, one for the Anthropic organization's admins and one for its billing contacts, and then merges the results by hand.

A single call to the Claude API's beta List Users endpoint, `GET /v1/organizations/users`, covers both. Its `roles[]` query parameter keeps users whose `role` equals one of the supplied values. The parameter is repeatable and the values are OR'ed together, so a user matching either one is returned. With the brackets URL-encoded:

```bash
curl "https://api.anthropic.com/v1/organizations/users?roles%5B%5D=admin&roles%5B%5D=billing" \
    -H 'anthropic-version: 2026-10-21' \
    -H "Authorization: Bearer $ANTHROPIC_API_KEY"
```

The accepted values depend on the organization type. `admin` and `billing` are accepted for Console and API organizations such as the studio's, while Claude Enterprise organizations accept a different set.